Elena, a tech lead, spent an afternoon building an environment at `claude.ai/code` with everything her team needs. Now she wants Claude's sessions in their Slack channel to use it, but it doesn't show up in the list of choices.

It never will. Environments created at `claude.ai/code` belong to an individual account, and the Claude Tag environment picker only lists environments scoped to the organization. The missing environment has to be created as an organization-shared environment from the **Cloud environments** page in admin settings at `claude.ai/admin-settings`. Once it exists there, it gets pinned on the scope, the level (such as the channel or its workspace) where the setting should apply. To verify, Elena starts a new thread and mentions Claude; if the fix worked, that thread's session runs on the pinned environment.